**Finding out which commands are available**

On her first week at a logistics startup, Aisha heard a teammate mention a shortcut command he uses with Claude. She could not remember its name and started searching old chat messages for it.

She can look it up inside the app instead. In the Code tab of the Claude desktop app, where Claude Code runs, typing `/` in the prompt box lets her browse what is available. Clicking **+** and then **Slash commands** is a second way in, for anyone who prefers the mouse. She can browse three kinds of entries: built-in commands, custom skills, and plugin skills. A skill is a reusable prompt that can be invoked whenever it is needed, and plugin skills are the ones that plugins add. The Code tab is available with a Pro, Max, Ultra, Team, or Enterprise subscription.